# Mentoring Session: After a Java Program Gets Its First Answer from Claude

Priya had just run this file, which uses the Java SDK for the Claude API, with `gradle run`.

```java
import com.anthropic.client.okhttp.AnthropicOkHttpClient;
import com.anthropic.models.messages.Message;
import com.anthropic.models.messages.MessageCreateParams;
import com.anthropic.models.messages.Model;

static void main() {
    var client = AnthropicOkHttpClient.fromEnv();
    var params = MessageCreateParams.builder()
        .model(Model.CLAUDE_OPUS_5_6)
        .maxTokens(1000)
        .addUserMessage("Name three uses for a spare shipping container.")
        .build();
    Message message = client.messages().create(params);
    for (var block : message.content()) {
        block.text().ifPresent(textBlock -> IO.println(textBlock.text()));
    }
}
```

**Priya:** It printed an answer. Where should my next hour go?

**Marek:** Spend it on the Messages API patterns: system prompts, stop reasons and multi-turn conversations. Every Claude integration uses them, so they come right after a working first call.

**Priya:** Our other services aren't in Java. Do those teams have libraries?

**Marek:** The web team has a TypeScript client SDK, the data team has one for Python, and the desktop team has one for C#. Claude Platform publishes reference documentation for those three and for its other client libraries.

**Priya:** I exported `ANTHROPIC_API_KEY` to make this run. Should everyone copy that?

**Marek:** Not automatically. The SDK and the `ant` CLI both read that variable, but a key is one of four methods that the Authentication documentation compares. The others are signing in with the CLI, App Attest and Workload Identity Federation. For local development, CLI sign-in with `ant auth login` is recommended.

**Priya:** If I sign in now, will this program use my sign-in?

**Marek:** Only when `ANTHROPIC_API_KEY` isn't set. The automatic use of your CLI credentials doesn't apply while that variable is present.